A team lead building a code-maintenance agent likes how Claude Code works in her terminal. She wants her agent to start from those same instructions plus one house rule, without writing an entire prompt herself.

`SystemPromptPreset` in the Python Agent SDK gives an agent Claude Code's preset system prompt. It is a typed dictionary with two required fields: `type` must be `"preset"`, and `preset` must be `"claude_code"`. The optional `append` string adds further instructions to the preset prompt.

```python
from claude_agent_sdk import ClaudeAgentOptions

options = ClaudeAgentOptions(
    system_prompt={
        "type": "preset",
        "preset": "claude_code",
        "append": "Add type hints to every function you touch.",
    },
)
```

If she omits `append`, the agent gets the preset with no additions. The dictionary also accepts the optional booleans `exclude_dynamic_sections` and `snapshot`.